**Native Claude API versus the OpenAI SDK compatibility layer: which has priority**

The native Claude API is Anthropic's priority for reliability and effectiveness. Its companion, the OpenAI SDK compatibility layer that lets an official OpenAI SDK call Claude, is meant to keep working fully and to avoid breaking changes, but it does not hold that priority. The native interface also gives the best experience and the complete feature set, which includes PDF processing, citations, thinking and prompt caching.